**Q: I wrote "every PR must have a release label" in our CLAUDE.md, so PRs that Claude opens from Slack are guaranteed to have it, yes?**

No. For Claude Tag (Claude in Slack), a `CLAUDE.md`, the conventions file at the repo root, is guidance, whereas a required status check is a gate. The line you wrote tells Claude what you want, but it doesn't enforce anything.

If a pull request must carry a label or pass a check, make that a repository rule rather than a memory note or a skill. Review works the same way. When you need an approval from someone other than the person who asked Claude for the change, enforce it as a rule on the repository.